Which requests need the larger token limit that leaves Claude Opus 5.6 room for a conversation summary? If the application asks for the summary explicitly, only that request needs it, and code should be ready for a summary that doesn't arrive. If summarizing is triggered by reaching a token threshold, all requests that enable the feature need it, since too low a value can silently truncate or drop the summary. The setting is `max_tokens` (at least 16,000; at `xhigh` or `max` effort, at least 64,000 and streamed), and the two cases are the on-demand and threshold modes of compaction, in beta.